**Create External Key (Claude API, beta)**

Create External Key is the beta Claude API endpoint `POST /v1/organizations/external_keys`. A call to it adds a CMEK external key config, which is a record that holds a KMS provider's identity and auth coordinates. The new config belongs to the organization of whoever made the call. The endpoint accepts an `anthropic-version` header, which is an optional string, for example `anthropic-version: 2026-10-21`.